The `put-trusted-access-program-account-enrollment` subcommand, run with `--opt-in enabled`, finishes the opt-in stage when you use the AWS CLI to set up zero data retention (ZDR) on Amazon Bedrock for end customers, meaning the customers your company serves with Claude.

```bash
aws bedrock put-trusted-access-program-account-enrollment \
  --program-identifier anthropic-zdr-platform \
  --opt-in enabled \
  --region us-east-1
```

A status of `enabled` tells you the AWS account is opted in. Hold the command until three things are true: Anthropic has approved the account, the account's program status reads `eligible`, and all traffic that isn't eligible for ZDR has left the account.